**On Bedrock, who decides eligibility when customers apply to Anthropic themselves?**

*New to this. Our contact at Anthropic said our customers will apply for ZDR directly, and I'm unsure what's left for us to do.*

Anthropic decides. Once Anthropic has told you that your end customers (the customers of your Claude-based product) apply to it directly for zero data retention (ZDR), you follow the process called "Let end customers apply for zero data retention" and don't run the eligibility check yourself.

On Amazon Bedrock, those end customers become eligible only after Anthropic approves them. Your part is to send each end customer an enrollment link and then check for approval. An end customer who has received the link but hasn't been approved isn't eligible yet.